**Why an unchanged Zoom Contact Center integration can break**

A Zoom Contact Center integration whose code nobody has edited can still fail in production if it depends on an old SDK. One cause is a quarterly cycle in which Zoom enforces minimum SDK versions, with the enforcement windows announced ahead of time. This account comes from the partner-built Zoom plugin for Claude, in the anthropics/knowledge-work-plugins repository, whose Contact Center skill describes it under the heading "Minimum Version Enforcement" in its versioning and compatibility notes.